# The order in which Claude's product surfaces arrive in a pilot

In most pilots at financial firms, according to the Claude adoption roadmap in Anthropic's guide "Claude for the financial industry", Claude's product surfaces come online in a specific order.

Skills and plugins come first because they are low-risk and high-reuse. Pre-configured plugins also help with what Anthropic calls the cold-start problem. Someone who opens Claude Cowork and has no idea what to do will close it, but someone who types `/morning-briefing` and receives something useful in ninety seconds returns. For that reason Anthropic advises champions, the people on the pilot teams, to use such plugins so that their first session delivers value. When champions go further and build their own skills, the roadmap reads it as a strong signal that the pilot is working. Its illustration is a credit analyst who converts a manual memo workflow into a skill that embeds the firm's template, credit policy and approval flow.

The Microsoft 365 add-ins follow. They extend what the pilot team has built into Excel, PowerPoint, Word and Outlook, where the bulk of front- and back-office work happens. Claude Cowork tends to arrive at the back end of the pilot, once the team is ready to move from single-document work to project-level work that spans files and apps.

Connectors are put in place earlier, before the pilot launches. The set usually begins with the Microsoft 365 connector for Outlook, Teams, SharePoint and OneDrive, together with one or two providers the pilot team uses, such as FactSet, S&P Capital IQ, Morningstar, Moody's, Chronograph or Egnyte. A firm can install these a la carte as MCP connectors or reach them inside one of Anthropic's finance plugins, where each still needs individual setup.